**Meeting minutes: token planning for a Claude route**

*Item 1: the setting.* Lena explained that effort is the Claude API setting for how many tokens Claude spends on a response, and that its calibration differs between models. A sweep sends one prompt at every level. Anthropic names two moments for it: adopting a model and tuning a route. The group is doing the second.

*Item 2: published figures.* Omar read out Anthropic's sample results. At `low`, output was 468–495 tokens with 14–16 thinking tokens. At `medium`, output was 540–569 with 77–97 thinking. The step from `xhigh` to `max` was the biggest, with output rising from 655–722 to 3,352–6,835 and thinking from 234–275 to 2,958–6,427.

*Item 3: can we plan from those figures?* Wei objected. The ranges come from three runs on Claude Opus 5.5, while Anthropic's sample code requests `claude-opus-5-6`, so the figures do not describe the model named in that code. Counts also depend on the prompt, and ours differ from Anthropic's. The group agreed to treat the numbers as an illustration only.

*Item 4: proposal to default to `max`.* Omar noted that `max` used about 5–10 times the output tokens of `xhigh` in the Claude Opus 5.5 runs. Anthropic advises using it only where a gain has been measured, and nobody has measured one on this route. The proposal was deferred.

*Actions.*
- Wei will sweep real requests from the route on the model that we call.
- Lena will read the answers at each level.
- The team will repeat the sweep whenever it adopts another Claude model.